**Release channel setting vanished from Claude Desktop after an MDM change**

*We set one device policy key to block full access for artifact apps. Now our developers say the Release channel option is gone and WSL sessions stopped working. Is that related?*

Yes. Setting any of the device policy (MDM) keys for installed artifact apps (beta) marks the computer as managed, even if you set only one. A managed computer changes in several ways: Claude Desktop hides the Release channel setting, and some features, such as WSL sessions, are turned off unless you allow them. Those two aren't the full list of changes.

If your developers need WSL sessions, you have to allow them as the admin. The keys apply to every account on the computer.